**Q: We have years of boards and docs in Whimsical already. Can Claude work with those, or does the plugin only make new things?**

Existing material is covered. With the Whimsical plugin from the Claude marketplace, you can search your Whimsical workspace, read existing boards and docs, make changes, and respond to comments. According to the plugin's listing, all four happen "without leaving your conversation with Claude." For example, you could ask Claude to find a board, read what is on it and update it, all in one chat. The plugin's tool list includes search, fetch, edit_board, edit_doc, get_comments and edit_comment.